# Design Note: A Tutoring Chat on the Beta Messages API

**Scope.** This note records the request design for a TypeScript tutoring chat that calls the beta Messages API (`POST /v1/messages`).

**Conversation state.** The app uses a Thread, which is conversation state held by the server. The first request sends `thread` with type `create`, and the server holds the state under that response's `id`. Follow-up requests use type `continue`, name the previous response in `previous_message_id` and send only the new turn's messages. The response shape is unchanged by `thread`, so the parsing code needs no separate path.

First request fragment:

```json
{
  "system": "You are a patient algebra tutor.",
  "thread": {"type": "create"},
  "thinking": {"type": "adaptive", "display": "omitted"}
}
```

Follow-up fragment:

```json
{
  "thread": {"type": "continue", "previous_message_id": "<id of previous response>"},
  "messages": [{"role": "user", "content": "Why do we flip the sign?"}]
}
```

**Role.** The tutor persona lives in `system`, the system prompt that supplies context and instructions such as a goal or role. It may be a string or an array of text blocks, and this app uses a string.

**Thinking display.** The interface shows answers only, so `display` is `omitted`, which redacts the thinking content and still returns a signature for multi-turn continuity. The value is set explicitly because the default depends on the model. Both `adaptive` and `enabled` configurations also accept `summarized` (thinking returned normally), `updates` and `titles`.

**Streaming.** `stream: true` delivers the response incrementally through server-sent events, and SDKs then return a raw event stream. The app calls `messages.stream()`, the recommended method in the TypeScript, Python and Ruby SDKs, which sets `stream` itself and accumulates the events into the final message.